A support-ticket triage product runs a nightly evaluation by replaying requests through the production code path, and that path charges each request to the customer's Claude account. No error ever appears.

The silence means nothing. With Linked billing, a beta feature of Claude Platform OAuth, an app may charge a customer solely for usage that customer directs: the Claude usage they and their users cause in the product. The owner's tests, evaluations, and work done for other customers are off limits. Because the Claude API has no way to verify this, responsibility rests with the app owner, who accepts the Linked Billing Beta Terms at app creation. The fix is to have the evaluation job set `bill_to` to `self` in `billing_policy`, or omit `billing_policy`, so that the triage company pays.